**`'role'` stays required in PHP array messages (Claude API version `2026-10-21`)**

`'role'` must still be present in any message that you write as an array with the PHP SDK version that sends API version `2026-10-21`. The split of `MessageParam` into one class per role leaves array messages as they were:

```php
['role' => 'user', 'content' => 'Hello, Claude']
```

Code that prefers objects finds the per-role classes, such as `UserMessageParam`, in the `Anthropic\Messages` namespace. The beta versions, such as `BetaUserMessageParam`, are in `Anthropic\Beta\Messages`.